**Why calls on an `mcpdo` connection may be refused**

Refused calls on a connection in the experimental MCP Inspector client `mcpdo` can mean that the MCP server asked a question during an earlier call and has not yet received an answer. A connection has room for only one such waiting question, and it blocks other calls until someone replies. The wait has a time limit: ten minutes without a reply ends in cancellation. This state is called a parked elicitation, and `mcpdo elicitation/respond <elicitationId>` is the command that answers it.